**Q: The MCP server told me its prompt list was good for five minutes, then changed it after two. Isn't that a bug on their side?**

The server is within the rules. In the Model Context Protocol (MCP) specification, version 2026-07-28, the time-to-live field `ttlMs` is a freshness hint and carries no guarantee. Servers MAY change the underlying data before the TTL expires.

So `ttlMs: 300000` on a `prompts/list` result tells your client that it can reasonably avoid re-fetching for five minutes. It makes no promise that the prompts stay unchanged for that period. Build your client on the assumption that a cached response still counted as fresh can differ from what the server currently holds.